**`Marketplace "claude-plugins-official" not found`**

Claude Code prints this error after you run `/plugin install <plugin>@claude-plugins-official` in a session on a machine where the official marketplace isn't registered yet. A marketplace is a catalog that Claude Code installs plugins from, and `claude-plugins-official` is the name of the official one. Register it, then repeat the install:

```text
/plugin marketplace add anthropics/claude-plugins-official
/plugin install <plugin>@claude-plugins-official
```

Once the add works, `/plugin marketplace list` includes the official marketplace.